The endpoint premium on partner-operated clouds is 10 percent. It is added to the global endpoint price when Claude is reached through a regional or multi-region endpoint on Amazon Bedrock or Claude Models on Google Cloud (Google managed), starting with Claude Sonnet 4.5, Claude Haiku 4.5, and Claude Opus 4.5. The first-party Claude API is handled separately: it is global by default, and it has data residency options with their own pricing.